**Q: If I resend Claude's old thinking blocks, it's guaranteed to use them, right? My app sometimes rewrites the system prompt mid-chat.**

There's no such guarantee. Thinking blocks are the parts of a Messages API response that hold Claude's reasoning. When you send them back from earlier turns, they go through checks that determine whether Claude can use them. Claude Platform's name for those checks is preserved thinking.

Your rewrites are relevant here. Changing the system prompt, the tools or earlier messages can make later thinking blocks invalid, and the preserved thinking rules say which edits are safe. Review them before you edit history. For ordinary turns, add the whole response to `messages` and return the thinking blocks unchanged, even the empty ones.